Dolores runs a small landscaping company. A property manager emailed her an agreement last week, and she wants it looked over without hunting through her inbox for the file first.

Anthropic's Small Business plugin, kept in the GitHub repository anthropics/knowledge-work-plugins, includes a skill called contract-review. A skill is one of the plugin's sets of instructions for a particular business job. This one comes with a reference file at `small-business/skills/contract-review/reference/gmail-fetch.md`, which tells Claude to use the Gmail MCP connector, the link between Claude and her Gmail account, to find contract attachments in recent email.

With Gmail connected, the file directs Claude to search her recent mail, confirm the right message with her, and read the attachment. The plugin does not provide legal advice, so Dolores should review the output herself and, where appropriate, with a qualified professional.